The team-chat skill of the partner-built Zoom plugin, in Anthropic's knowledge-work-plugins GitHub repository, includes a deployment guide with a "Recommended Production Setup". The first recommendation there is to run a Zoom Team Chat or Chatbot integration behind a reverse proxy, a server that sits in front of the app and forwards requests to it. The guide gives TLS termination as the proxy's role.